**Previewing Managed Agents changes before applying them**

Syncing an agent file and an environment file with Anthropic's `ant` CLI (2.18.0 or later) shows a plan and waits at a terminal for one of three answers: (y)es, (n)o or (d)etails.

```sh
ant apply agents/summarizer.md environments/cloud.yaml
```

For a field-by-field view that leaves every resource untouched, add two options, `--dry-run` and `-v`:

```sh
ant apply --dry-run -v agents/summarizer.md environments/cloud.yaml
```